Rosa, a customer success lead, notices that her team types one-line questions into Claude and has never linked it to Salesforce or Slack, although the admin made both available. Claude Academy's rollout playbook calls this the chat trap: users default to short prompts with no connectors, the links that give Claude access to the tools a team uses.

Enablement has to demo delegation side-by-side with chat. In such a demo, the team's champion (its adoption lead) shows the same task done once as a short prompt without connectors and once as a delegated task with connectors, so people see the difference in output.

Rosa should also push users to authenticate connectors when they get provisioned. Until they do, Claude cannot reach the tools and data their work depends on.